A payment integrity analyst already maintains billing rules and asks whether a Claude-based tool would miss the basic violations those rules find. In the fraud-detection skill of Anthropic's Claude for Healthcare plugin, that ground is covered by the first stage, Detect, which uses 22 deterministic detectors numbered D1–D22 and makes zero model calls.

The skill's README says these detectors catch what rule engines catch. Its examples are National Correct Coding Initiative (NCCI) procedure-to-procedure (PTP) and medically unlikely (MUE) edits, Office of Inspector General (OIG) and state exclusions, impossible days, global-period unbundling, opt-out billing and third-party liability (TPL).

For the analyst, this means the familiar checks run as fixed logic over the claims in `corpus.duckdb`. Claude comes in afterward, for judgment calls that a rule engine cannot make. All outputs remain indicators for human investigation.